**How to get and read an ad export with the ad-manager skill**

The ad-manager skill in Anthropic's Small Business plugin treats a CSV export as the default way to obtain ad data, not as a fallback. It directs Claude through these steps.

1. **Ask for the file.** The Google Ads wording is: "In Google Ads, go to Campaigns, set the date range to last 30 days, click the download icon, choose CSV." The TikTok wording is: "Ads Manager, Campaign tab, Export, last 30 days." For a question about trend, request 90 days too and explain that "30 days tells us where we are, 90 tells us which way it's moving."

2. **Map the headers.** Names vary by platform and export settings, so they are mapped and never assumed.

| Needed | Common column names |
|---|---|
| Spend | `Amount spent (USD)`, `Cost`, `Total spent` |
| Impressions | `Impressions`, `Impr.` |
| Clicks | `Clicks (all)`, `Link clicks`, `Clicks` |
| Results | `Results`, `Conversions`, `Leads`, `Purchases` |
| Cost per result | `Cost per result`, `Cost / conv.`, or compute it |

The date range usually sits in a header row above the table.

3. **Check what a result means.** `Results` may be a lead form in one campaign's row and a page view in another's. Read the `Result type` column if it exists. Without it, say that results are not comparable across campaigns and do not sum them.

4. **Clean the numbers.** Currency symbols and thousands separators arrive as text, so strip them before arithmetic.

5. **Name any missing column**, such as conversions, and offer the export setting that would include it.